For a class presentation, a high school student needs a few concrete examples with numbers. She writes to Claude: "I was reading about renewable energy and geothermal energy sounds neat. What countries use it?" Nothing in that message says how many countries she wants or that she needs figures.

The fix is to make the prompt direct, as the Claude Academy course "Claude with Amazon Bedrock" shows with this same request. A direct prompt to Claude uses an instruction in place of a question and opens with an action verb:

"Identify three countries that use geothermal energy. Include generation stats for each."

The musing about her reading is gone. The verb "Identify" starts the request, the count is set at three, and a second instruction asks for the generation stats her slides require.